A PHP chat application that stores its history and later sends Claude's thinking blocks back to the Claude API has one field it must not trim, rewrite or otherwise alter. The field is an opaque string attached to each block of extended thinking, and it has to return character for character as it arrived. The Anthropic PHP SDK exposes it as `$block->signature` on `ThinkingBlock`.

```php
use Anthropic\Messages\ThinkingBlock;

$signatures = [];
foreach ($message->content as $block) {
    if ($block instanceof ThinkingBlock) {
        $signatures[] = $block->signature; // store unmodified
    }
}
```